The initiating-coverage skill's valuation reference, in the equity-research plugin of Anthropic's anthropics/financial-services repository, lists the data that a trading comps analysis (valuation against similar public companies) needs for each company: current stock price and shares outstanding, financial statements for the latest fiscal year, next-year consensus estimates (NTM, next twelve months) and historical growth rates. From these inputs it derives three market metrics:

```
Market Cap = Share Price × Shares Outstanding
Enterprise Value = Market Cap + Debt + Minority Interest + Preferred - Cash
Net Debt = Total Debt - Cash & Equivalents
```